# Content blocks and conversation history in Claude Sonnet 5.5

A Claude API response from Claude Sonnet 5.5 is a sequence of content blocks, and each block has a type. A client that treats the first block as the reply makes an assumption the model doesn't guarantee. Under adaptive thinking, the opening block can be a `thinking` block, and with the default `display: "omitted"` its `thinking` field is empty. Under `thinking: {"type": "between_tools"}`, the setting that skips up-front thinking, the opening block can be a progress update, which also has the type `thinking`. In both modes the reliable method is to select blocks by type and ignore position.

Progress updates deserve attention because what the client sees differs from what the model can recover. While working with tools, Claude Sonnet 5.5 writes notes between calls about what it found and what it will do next. With `between_tools`, a note that runs past a sentence or two is delivered as a `thinking` block holding a summary. When the client returns that block on the next request, the model receives the complete note it originally wrote, and not the summary. The blocks therefore go back unchanged, together with everything else in the assistant turn.

Displaying a response and storing it are separate jobs. A chat interface for a deployment assistant might pick out certain blocks to render, while its history keeps the whole assistant turn exactly as received.

History under `between_tools` has one more constraint: the effort level, which governs how much the model thinks, is fixed for the conversation. Per-message effort is a beta feature for changing the level partway through. A per-message `output_config.effort` that differs from the level in effect is answered with a 400 error under `between_tools`. A session that should spend more effort on some turns than others needs adaptive thinking.